The network team at a fitness-app company insists that the firewall is fine, and the diagnostic output agrees: name lookup, connection and encryption all succeed. Still, Claude can't reach the class-booking tools, and one check about a neighbouring local component fails.

In an MCP tunnel for Claude Enterprise, that is the `local proxy` check of the tunnel client's `doctor` command:

```bash
docker compose exec tunnel-client /tunnel-client doctor --config /etc/tunnel-client/config.yaml
```

When `local proxy` fails, the place to look is the proxy's own logs. The developer finds the error there and looks it up among the proxy errors. Because this install uses Docker Compose, there is one more thing to verify: `proxy.url` in `config/tunnel-client.yaml` must be `http://mcp-proxy:8080`. That extra check is specific to Docker Compose. For research preview tunnels, the procedure applies on release 3.0.0 or later only.